Starting a Zoom meeting as host from an Android app built on the Meeting SDK calls for a token that authorizes the host. The Zoom REST API token flow supplies it. According to the Android Meeting SDK reference in the Zoom plugin for Claude, which lives under `partner-built` in the anthropics/knowledge-work-plugins GitHub repository, the environment variable that carries this token is `ZOOM_ZAK`.